CLAUDE.md Management, a Claude marketplace plugin for maintaining and improving CLAUDE.md project memory files, does not apply its proposed changes on its own. It displays each proposed change as a diff for the user to look at, and the changes are applied only with that user's approval, according to the plugin's listing.